A new to-do item can become the third line of a stored list by being placed after line 2. In an eight-line file, the value `0` would put it first and `8` would put it last, and those two numbers bound the accepted range. Your application confirms the change with `The file /memories/todo.txt has been edited.` The request that does this is the Claude API memory tool's `insert` command, and the number goes in `insert_line`.

```json
{"command": "insert", "path": "/memories/todo.txt", "insert_line": 2, "insert_text": "- Review memory tool documentation\n"}
```